# Questions and answers: reading Claude Tag's replies in Slack

**A member says Claude "isn't working" in a channel. Where does an admin start?**

Ask for the exact reply. With Claude Tag, an access or connection error usually means Claude did respond but couldn't reach something: a connected service, a repository, or a capability that the sender's seat doesn't include. A reply saying Claude is disabled or off points to a switch instead.

**Would a channel set to Legacy (disabled) produce an access error?**

No. A channel still set to **Legacy (disabled)** gets a notice or no reply at all.

**What does "Claude is disabled in this channel. Your admin can re-enable it here." indicate?**

In a setup with per-channel switches, **Enable Claude Tag in this channel** is off. Someone set it that way on the channel's page, or the channel inherited it from its workspace, or from the **Slack** page where **Respond in all channels** is off.

**Why did one member get a link to the Claude Tag product page instead of admin settings?**

That member isn't a Slack workspace admin. The opening sentence, "Claude is disabled in this channel.", never varies, but a non-admin sender is then told to ask their Claude workspace owner to re-enable it and is linked to the product page.

**The notice begins "Claude is off in channels shared across your Slack workspaces". Is that the same problem?**

It is narrower. The notice can appear in a channel shared across workspaces in an Enterprise Grid and means **Respond in all channels** is off. An Owner or Claude Tag admin opens `claude.ai/admin-settings/claude-tag`, selects the **Slack** row on the **Channels** tab, and turns it on. Enabling the channel's own switch leaves the notice in place.